Two services at a photography-portfolio site work with per-user records on Claude Platform on AWS. The signup service creates them and requests enrollment links, while a support panel only looks them up. The developer wants each service to have just its share of permissions.

Six user profile IAM actions are available:

```text
CreateUserProfile               POST   /v1/user_profiles
ListUserProfiles                GET    /v1/user_profiles
GetUserProfile                  GET    /v1/user_profiles/{id}
UpdateUserProfile               POST   /v1/user_profiles/{id}
DeleteUserProfile               DELETE /v1/user_profiles/{id}
CreateUserProfileEnrollmentUrl  POST   /v1/user_profiles/{id}/enrollment_url
```

The signup role gets `CreateUserProfile` and `CreateUserProfileEnrollmentUrl`. The support role gets `ListUserProfiles` and `GetUserProfile`. All six actions are account-scoped, so a statement naming a workspace ARN as its `Resource` grants none of them. Both policies use `Resource: "*"`.